Most bank-reconciliation sessions in a bookkeeping tool on Claude Sonnet 5 run without a break, but at month end users keep leaving to hunt for receipts. The developer wants dollar figures before deciding how long cached context should live.

Prompt caching offers a 5-minute and a 1-hour duration. Anthropic ran a 20-issue triage job on Claude Sonnet 5 on August 23, 2026, with cache reads at that model's price of $0.20 USD per million tokens. Cost per session, in USD:

| Turns paused | 5-minute | 1-hour |
| --- | --- | --- |
| None | $0.60 | $0.70 |
| 5% | $0.69 | $0.70 |
| 10% | $0.99 | $0.71 |

Uninterrupted sessions favor the 5-minute setting by ten cents. If month-end users pause on a tenth of turns, the 1-hour setting saves 28 cents. The near tie at 5% arose because those pauses fell on small prefixes.